`CMA_watch_subagents_live.ipynb` is a Claude Managed Agents tutorial in anthropics/claude-cookbooks that builds a curriculum-planning team you can watch in real time. It builds on the shapes used in `CMA_coordinate_specialist_team.ipynb`. Four features are covered: per-thread `event_deltas`, which let subagent text stream live; `initial_events` on session create; per-agent model `effort` as a cost lever; and versionless `agents.update`.